Prompt-behavior tuning and silent default handling are both covered by `/claude-api migrate`, the `claude-api` Agent Skill's subcommand for adopting a newer Claude model. The first flags prompts that might behave differently on the target model: those for length control, tool triggering, subagents and instruction following. The second applies to Claude Opus 4.8 and Claude Opus 4.7. When reasoning is surfaced to users, the subcommand opts back into thinking summarization with `thinking.display: "summarized"`.